**Q: With Claude Cowork, I still have to pull the background material together myself each morning before it can help, right?**

Not according to Anthropic's Claude Cowork product guide. The guide says that once Claude Cowork is reading your folders and is connected to your apps, the gathering of context is already done by the time you sit down. That claim depends on its condition: the folder access and the app connections have to be in place first. The benefit Anthropic describes is about attention. Your mornings open up, and the work that needs you personally gets "the version of you that hasn't already spent four hours hunting for context."